A machine-learning engineer starts a five-hour training job from a Claude Code cloud session. She used to chop such jobs into pieces by hand, because commands running in the background have a two-hour limit.

Claude Code 2.1.349 (December 16, 2026) improved this for cloud, `-p` and Agent SDK sessions. When a background command reaches its two-hour limit, Claude can keep waiting for a long job, or resume it. The limit still exists, but Claude has a way to carry on past it in those three kinds of session.

The release covered a second interruption as well. Background commands can be stopped because memory runs low, and Claude became able to restart one, either to keep waiting for something or to resume a job. Her cloud session qualifies, and so would a `claude -p` script.